**Scope of `event_deltas[]` previews across threads**

`event_deltas[]` previews, the text streamed while a model generates, are thread-scoped in Claude Managed Agents (beta) multiagent sessions. A child thread's previews go out on that child's stream and nowhere else; they are never cross-posted to the session-level stream. Previews on the session-level stream cover the primary thread alone, where the coordinator's trace appears. No parameter widens that scope, so live subagent text requires a connection to `GET /v1/sessions/{sid}/threads/{tid}/stream`.